Whether an interaction may pass through the MCP client determines which kind of elicitation an MCP server uses. Structured data that can be collected in band, optionally validated against a JSON schema, is requested with form mode. Sensitive interactions that must stay out of the client are sent to an external URL with URL mode. This two-mode split comes from Model Context Protocol proposal SEP-1036 (created 2025-07-22, now a Final historical record), in which "form" is a new label for the elicitation capability that was already in the protocol.